The workspace picker is the browser step in which Claude's `ant` CLI has you select a workspace, and it appears the first time you run `ant auth login` under a profile (a stored sign-in). Members of more than one Claude Console organization select the organization before the workspace. The CLI then receives a token scoped to the selected workspace and can see only the resources that belong to it. Passing a workspace ID skips the picker:

```bash
ant auth login --workspace-id wrkspc_01...
```